**Two betas that need special care on Google managed retries**

On Claude Models on Google Cloud (Google managed), a retry that redeems a fallback credit token (beta) must omit one beta and match another. The one to omit is `fast-mode-2026-02-01`, which on the Claude API is simply free to differ from the refused request. The one to send exactly as before is `thinking-binding-controls-2026-08-01`. Amazon Bedrock also demands that this second beta match, while other platforms exempt it from the rule that both requests carry the same betas.